**Three situations that Claude Code began flagging in version 2.1.323**

If Perforce settings are present while the Perforce mode is off, Claude Code 2.1.323 shows a notice at startup, one time only, that names `CLAUDE_CODE_PERFORCE_MODE`. If a plugin's language server fails to start, a warning identifies the server and says what to check. And if a Bash allow rule puts a `*` inside a variable's value, a warning appears at start-up; the changelog's example rule is `Bash(PORT=* npm run dev)`.